# Translation drill: default commands for an install named `crm-tunnel`

The standard Kubernetes commands for a Claude Enterprise MCP tunnel assume the name `mcp-tunnel`, which serves as the Helm name, the namespace and the deployment name. An install with a different install name substitutes its own wherever `mcp-tunnel` appears, in every step and command.

**Task.** Your tunnel was installed as `crm-tunnel` and is deployed with `kubectl apply`. Write the commands that roll out an edit to the running stack while interrupting as few calls as possible.

**Answer.** For `kubectl apply`, as for Helm, the edit belongs in `values.yaml`. From the directory that holds that file, render the chart with the version and digest you verified, and apply the result:

```bash
helm template crm-tunnel \
  oci://us-docker.pkg.dev/anthropic-public-registry/charts/tunnel:<chart-version>@<chart-digest> \
  -n crm-tunnel \
  -f values.yaml > rendered.yaml

kubectl apply -f rendered.yaml
```

Kustomize can deploy `rendered.yaml` instead. Next come the two checks that Helm and Argo CD installs also use, in this order:

```bash
kubectl -n crm-tunnel rollout status deployment/crm-tunnel
kubectl -n crm-tunnel get pods -l app.kubernetes.io/component=gateway
```

**Marking notes.**

- The name changes five times: the Helm name and `-n` in the render command, `-n` and the deployment in the status command, and `-n` in the pod listing.
- The chart address and the `gateway` label contain no `mcp-tunnel`, so they stay as written.
- A finished status command is only part of the evidence. The change is done when the old pods are all gone and every new pod is Ready, that is, connected to Anthropic.
- If a later task has no `kubectl apply` or Kustomize instructions, use the Helm ones. Argo CD installs follow that fallback too.